**Q: Short version, please: what are the dos and don'ts in the applying-brand-guidelines example skill?**

The quick reference card in the skill's sample REFERENCE.md, in Anthropic's claude-cookbooks GitHub repository, gives five of each for the fictional Acme Corporation.

The must-haves are the company logo on the first page or slide, the correct brand colors with no variations, approved fonts only, consistent formatting throughout, and a professional tone of voice.

Under "Never Use", the card bans competitor logos or references, unapproved colors or gradients, decorative or script fonts, pixelated or stretched logos, and informal language or slang.